A backend developer is writing a request for a wallet's current DeFi holdings and needs to know what to send and what comes back. The `tres-asset-balance-validation` skill in the TRES Finance plugin for Claude Code shows the TRES GraphQL query `getStatelessWalletsPositions`:

```graphql
query {
  getStatelessWalletsPositions(
    walletIdentifiers: ["0x..."],
    platform: ETHEREUM,
    application: "aave-v3"
  ) {
    walletIdentifier
    displayName
    positionType
    platform
    children {
      symbol
      amount
      assetIdentifier
      fiatValue
    }
    fiatValue
    id
  }
}
```

Two parameters are required. `walletIdentifiers` is an array of wallet addresses, and `platform` must be an enum value such as `ETHEREUM`, `POLYGON` or `ARBITRUM`. Each result includes `walletIdentifier`, `displayName`, `positionType`, `platform`, `fiatValue` and `id`, plus `children` with `symbol`, `amount`, `assetIdentifier` and `fiatValue`. The skill warns that omitting `application` yields empty results.